**Does Claude need computer use to drive the iOS Simulator? I assumed it would take over my screen.**

That depends on where you run Claude Code. In Claude Code Desktop on macOS, Claude controls the simulator directly and shows the app in the iOS Simulator pane, a public beta feature that streams the simulated device beside your conversation. Computer use isn't needed there, and your screen stays yours to keep working on. The Claude Code CLI is different: from the command line, Claude reaches the iOS Simulator through computer use. If you want Claude to test an iOS app while you do other things on the same Mac, pick the desktop app.